**Someone with a stale impression:** I heard dollar caps on agent sessions were limited to the direct Claude API and the top-end models. We're on Google Cloud with a Haiku agent. Out of luck?

**Answer:** No. Claude Managed Agents session budgets are in beta on three platforms: the Claude API, Claude Platform on AWS, and Claude Models on Google Cloud (Anthropic managed). On each, they cover all Managed Agents models, a list that includes `claude-haiku-5-5` and `claude-haiku-4-5-20251001` alongside models such as `claude-sonnet-5-6` and `claude-opus-5-6`. The required beta header is:

```
managed-agents-2026-04-01
```

The status is beta on every model and on all three platforms. The feature belongs to Managed Agents and isn't available in the Messages API.